Message order determines whether the Claude API stores a thread you restart from a summary. Leaving older messages ahead of the summary, or closing the request with an `assistant` turn that includes text or other blocks, might produce an answer that is never saved; the following continue request fails with 404. For threads that use threshold compaction (beta, `compact_20260112` edit), the safe layout opens with an `assistant` message holding the `compaction` block, and any recent turns added after it end on a `user` message.